**Case study: two workspaces, two Amazon S3 buckets**

A platform team turned on Enterprise Frontier Safeguards (EFS), a Claude Platform beta feature, for two new workspaces. Each needs a bucket under **Sealed Safety Data storage**, the setting that decides where Anthropic sends encrypted prompts, responses and model reasoning. Until the selection takes effect, that data might go to Anthropic-managed storage.

The first workspace got an unused bucket. The team sent test requests containing no sensitive data and watched the prefixes `slab/` and `safeguards-data/slab/`, since objects appear under one of them once the selection is active. The first object arrived at 14:05. Real traffic has to wait 10 minutes after that first object, so the team held it until 14:15.

The second workspace was pointed at a bucket that an older workspace was already writing to. New objects kept arriving there, but they proved nothing about the second workspace, because the older one could have produced them. In that situation the step is to ask the Anthropic account team before sending real traffic, and the team did so.

While waiting, an engineer checked who was reaching the buckets. Neither bucket was in `us-east-2`, yet she opened **Event history** in AWS CloudTrail in `us-east-2`, which is the region to use wherever the bucket lives. She went through each `AssumeRole` call into the IAM roles that the setup had created. All of them should originate from the Anthropic AWS account named in the setup file. The team's file came from the Claude Console and named account `804820989669`, and every call matched it.